**Why a workspace spend limit can look 100 times too large**

A report built on Anthropic's Compliance API might show a $250 workspace API spend limit as 25000. That happens when a value in USD cents is read as dollars. The `workspace_spend_limit_updated` activity from `GET /v1/compliance/activities` states both of its thresholds in cents, so dividing by 100 gives dollars. The fields affected are `previous_limit_usd` (before the change) and `limit_usd` (after it), whose `_usd` suffix doesn't mean whole dollars.